**Briefing for team leads: Agent Skills**

**Subject.** Agent Skills are reusable capabilities for Claude that Anthropic builds on files and folders.

**The case Anthropic makes for teams.** A company can package its procedures, its best practices and its institutional knowledge into skills. According to Anthropic, teams then work consistently, and people who have just joined get expert-level results from day one.

**What a team starts with.** Claude comes with built-in skills for common workflows. Two additions are possible beyond those. An organization can add its own procedures as skills so that, as Anthropic puts it, "everyone gets consistent results". Individuals can also build skills from scratch that fit how they personally work.

**Where the skills run.** The same skill works on Claude.ai, in Claude Code and through the API. No modification is needed for each platform, so a team whose members use different ones among the three does not have to rewrite a skill for each.

**Work with several steps.** Skills can be combined for multi-step workflows. Anthropic states that Claude uses the skills that are needed at the time they are needed, and that nobody has to select them manually.

**Summary of the three kinds of skill**

| Kind | Purpose |
|---|---|
| Built-in | Common workflows |
| Organizational | The organization's procedures and knowledge |
| Personal | How one person works, built from scratch |